# Comparing option objects in the Zoom Apps SDK: Layers and Collaborate

The zoom-apps-sdk skill of the Zoom plugin for Claude (GitHub repository anthropics/knowledge-work-plugins) documents `@zoom/appssdk` methods by category. Two of those categories, Layers APIs and Collaborate APIs, differ in size and in the options that their examples pass.

Layers APIs contain three pairs of drawing and clearing methods, for participants, images and web views. In the reference's examples, each clearing method receives an object with a single identifier, and the key differs from method to method. Collaborate APIs is a much smaller category, with `startCollaborate(options)` as the only method listed under it.

| Method | Category | Key in the example | Example value |
|---|---|---|---|
| `clearParticipant(options)` | Layers APIs | `participantUUID` | `'uuid'` |
| `clearImage(options)` | Layers APIs | `imageId` | `'id'` |
| `clearWebView(options)` | Layers APIs | `webviewId` | `'my-view'` |
| `startCollaborate(options)` | Collaborate APIs | `shareScreen` | `true` |

All four calls are written with `await`:

```javascript
await zoomSdk.clearParticipant({ participantUUID: 'uuid' });
await zoomSdk.clearImage({ imageId: 'id' });
await zoomSdk.clearWebView({ webviewId: 'my-view' });
await zoomSdk.startCollaborate({ shareScreen: true });
```

Spelling deserves attention in the web view call. The method name `clearWebView` has a capital V, while its option key `webviewId` has a lowercase v. That key also appears in `drawWebView(options)`, the method that draws a web view.

The kind of value separates the two categories as well. The three clearing examples each pass a string that identifies a participant, an image or a web view. The `startCollaborate` example passes no identifier, and its `shareScreen` option holds the boolean `true`.